`terraform import` works with the `anthropic_beta_memory` resource of the Anthropic Terraform provider and brings an existing memory under Terraform's management. A memory is a text document at a path inside a memory store. The import ID has two parts joined by a slash, with the memory store ID first and the memory ID second:

```shell
terraform import anthropic_beta_memory.example_beta_memory '<memory_store_id>/<memory_id>'
```